**New sessions can't start after an environment was deleted**

When new Claude Tag sessions fail to start in Slack channels that match a name pattern, check whether the workspace or organization-wide **Slack** page is set to a self-hosted environment that has since been deleted. An Owner fixes this by choosing another value in **Environment**, under **Sessions** on that scope's **Advanced** tab. The matching channel rule won't fill the gap, because a rule never replaces a setting whose self-hosted environment is deleted.